A developer runs a code-review bot in Go on the Claude API's beta message types. Some of its messages set `ClearAt` and `OutputConfig` directly on a `BetaMessageParam`. After the upgrade to Go SDK v2, neither field is there, and references to the `BetaMessageParamClearAt` type no longer resolve.

Both fields have relocated. In v2, `BetaMessageParam` is a union of separate user, assistant and system types, and `ClearAt` and `OutputConfig` now live on the system one, `BetaSystemMessageParam`. The bot sets them on that struct and places a pointer to it in the union's `OfSystem` field.

The naming followed the move. The type once called `BetaMessageParamClearAt`, together with its constants, now has names beginning with `BetaSystemMessageParamClearAt`. Searching the bot's code for the old prefix and substituting the new one finds the references to update.